**An omitted workspace or an IP condition behind refused AWS KMS calls**

Imagine an AWS KMS key that is enabled, with Anthropic's access still in place, while Claude Platform requests in one workspace come back with a 400. Open the key policy and, if it lists workspaces, look for the failing workspace among them. Should it be there, move on to any IP condition that could be blocking Anthropic's outbound IP addresses. Both of these AWS KMS problems surface as the customer-managed encryption key (CMEK) error `cmek_key_disabled`.